# Worked example: pausing `claude -p` at a question with `"defer"`

A web app runs Claude Code as a subprocess with `claude -p` and reads its JSON output. No terminal exists for the user to type in, so the app's `PreToolUse` hook, which runs before a tool executes, uses the `"defer"` decision. That decision lets a calling process pause Claude at a tool call, gather input in its own interface, and resume. The run starts with a permission host passed through `--permission-prompt-tool`, so that `AskUserQuestion` is offered.

**Pause.** Claude calls `AskUserQuestion`, and the hook returns `permissionDecision: "defer"`. The tool doesn't execute, the pending call remains in the transcript, and the turn ends with this result:

```json
{
  "type": "result",
  "subtype": "success",
  "stop_reason": "tool_deferred",
  "session_id": "abc123",
  "deferred_tool_use": {
    "id": "toolu_01abc",
    "name": "AskUserQuestion",
    "input": { "questions": [{ "question": "Which framework?", "header": "Framework", "options": [{"label": "React", "description": "Component library"}, {"label": "Vue", "description": "Progressive framework"}], "multiSelect": false }] }
  }
}
```

**Collect.** The app reads `deferred_tool_use`, displays the question, and the user picks Vue.

**Resume.** The app runs `claude -p --resume abc123` with the same permission host. The pending call fires `PreToolUse` again.

**Answer.** This time the hook returns `permissionDecision: "allow"`. Its `updatedInput` contains the original `questions` array plus `"answers": {"Which framework?": "Vue"}`, which maps the question's text to the choice. The tool executes and Claude carries on.

Testing the same hook in an interactive terminal session gives a different result: a `"defer"` for a call in the main conversation there sends the call through the normal permission flow.